To improve the catering-quote instructions that his event venue already gives Claude, a developer plans to invent a dozen pretend customer requests and tune against them.

Those instructions are an existing Agent Skill on Claude Platform, and iterating on an existing Skill calls for real workflows. Claude B, the instance that has the Skill loaded, should receive actual tasks instead of test scenarios: this week's genuine quote requests, for example. While it works, he notes where it struggles, where it succeeds and where it makes unexpected choices. He brings those notes and the current `SKILL.md` to Claude A, the instance that helps refine the Skill, applies the changes, and tests again with Claude B on similar requests. He repeats this observe-refine-test cycle whenever new scenarios come up, so each round rests on real agent behavior.